**Worked example: a notification center from idea to code in Claude Design**

Priya, a product manager, wants a notification center with filtering and bulk actions. She describes the feature to Claude in a conversation. Claude Design builds a first prototype from her organization's design system, the stored set of colors, type and components, and puts each screen on its own artboard.

Tomas, the designer, refines the artboards. He then wants to see states that the first version lacks. A new state is a larger change, so he asks for it in the conversation:

"Show how this page handles the empty state, the error state and a loading state. Put each on its own artboard next to the current one."

Priya shares the design for an async review. The team gets "Can comment" access, which lets them run clickable artboards, click an element to read its size, spacing and colors, and comment on what they click. A director gets "Can view" access, so she can inspect and play the prototype but can't comment or change anything.

One reviewer reports that the filters don't respond. He hadn't pressed Play above the artboard. Had the artboard shown no Play button, Priya would have asked Claude to make it clickable.

After the review, the work passes to Dana, an engineer. The design wasn't made in Claude Code, so Priya gives Dana edit access. Dana opens Claude Code inside the repository, pastes the link to the design and asks Claude to implement it.